Being an admin in both places is not enough to locate a connector in the Claude Console and submit it for the **Continue with Claude** dialog box (beta). Admin is the correct role on the Console side, but on claude.ai that role lacks listing management, and custom roles might fail too. A single account has to combine Console Admin with a listing-managing role in the claude.ai organization owning the listing. For Team and Enterprise plans, that means Owner or Primary owner.